To save a pipeline run, a developer on a crossword-clue generator wants one commit that registers her encryption key and hooks it to the team's Claude workspace. Her Anthropic Terraform provider block uses the Claude API, and on that platform the work comes in stages.

1. Grant Anthropic access to the key.
2. Apply the `anthropic_external_key` resource, which represents the key in Terraform, on its own.
3. Validate the key.
4. Set `external_key_id` on the `anthropic_workspace`, and apply.

Her single commit becomes two, with validation in between. The last step is the one that can't be undone: after attachment, the workspace keeps that key, and it can be neither detached nor replaced. This order is specific to provider blocks on the Claude API. Claude Platform on AWS and Claude Models on Google Cloud (Anthropic managed) have their own procedures.